A graduate student writing her own solver for the desk_agent eval in Anthropic's claude-cookbooks repository gets a different total from the answer key on any claim involving a part that wears out with use. She suspects her age calculation.

In the made-up Acme Insurance manual, step 9.4 handles wear items, those in the Appendix A wear category, using the 3.3 schedule. Part age is the number of whole years from the date the part was last replaced according to the service history, or from the vehicle's first in-service date if it never was, up to the date of loss. The depreciation percent is the yearly rate times the age minus any years stated after "after year". It never drops below 0% and never exceeds the stated maximum. The reduction applies to the payable part price only, so labor on that line keeps its full payable amount.